Claude needs a cue for when to go looking for more tools. In the November 24, 2025 Claude Cookbook recipe on tool search with embeddings, written in Python, that cue is three sentences long: "Search for available tools that can help with a task. Returns tool definitions for matching tools. Use this when you need a tool but don't have it available yet." This wording is the description attached to the custom meta-tool `tool_search`.